**Can I count on `(await next(e)).value` always existing in a Claude Code mod's `settings.read` hook? And is it always the original merged settings?**

No on both counts. `next(e)` calls the next handler in the chain and resolves to either `{ value }` or `{ deny }`.

With `{ value }`, you get the merged settings, or one source's settings when `e.source` is set because a mod asked for a single source. If a hook that runs after yours returned its own `{ value }`, you get that hook's `value` instead.

With `{ deny }`, a later hook refused the request. That result has no `value`, and you should return it unchanged:

```javascript
const read = await next(e)
if (!read.value) return read
```